Show notes for a podcast network live in one text file per episode, and producers send requests such as "what's in the season two folder?", "fix the guest's misspelled surname", "add a sponsor line after the intro" and "start notes for episode 41". The developer planned four custom functions.

Claude's text editor tool, supplied through the Messages API under the name `str_replace_based_edit_tool`, already covers these jobs with one command each:

- Listing the folder or reading an episode's notes is `view`.
- Correcting the surname is `str_replace`, a precise swap of existing text.
- Adding the sponsor line at a chosen spot is `insert`.
- Starting episode 41's file is `create`.

The tool is client-side: Claude sends the command in a `tool_use` block, and the developer's application performs it and replies with a `tool_result` block.